Pushed authorization requests change the route that sign-in values take in Sign in with Claude (beta). With a pushed authorization request (PAR), your back end sends `state`, `nonce`, `scope`, `redirect_uri` and the code challenge straight to `auth.claude.com`, along with its client assertion (a short-lived JWT from your identity provider), and gets back a short-lived `request_uri`. The browser then carries just that `request_uri` and your client ID. A public client has no client assertion and leaves it out.